**Q: Forgive the beginner question, but what is a text embedding, and what would I do with one once I had it?**

A text embedding is text expressed as numbers. An embedding model takes a sentence or document and returns a numerical representation of it, and comparing two of those representations tells you how semantically similar the texts are, meaning how close they are in meaning.

That measurement supports several jobs. In search, it finds documents that are similar to a query. In recommendations, it surfaces items that resemble one a user is reading. In anomaly detection, it points to text that is unlike the rest.

If you build on Claude Platform, note that Anthropic has no embedding model of its own. You get embeddings from a vendor such as Voyage AI by MongoDB.